Running your own bucket is not a precondition for encrypting Claude data with a key from your own key management service. A Claude Platform organization can do so on Anthropic-managed storage, where the choice belongs to Enterprise Data Controls and can turn on Access Transparency. It can also do so under Enterprise Frontier Safeguards (EFS), the beta offering in which eligible organizations keep data in their own cloud account. In both arrangements, the key that the organization holds is called a customer-managed key.